**Calling List Connector Requests with curl**

List Connector Requests in the Claude API's Connectors API, a beta for Claude Enterprise organizations only, lists members' requests for connectors in claude.ai's directory. The curl call below sends the API version, the required beta header, and the key from `$ANTHROPIC_API_KEY` as a bearer token.

```bash
curl https://api.anthropic.com/v1/organizations/connector_requests \
    -H 'anthropic-version: 2026-10-21' \
    -H 'anthropic-beta: ce-connectors-2026-09-16' \
    -H "Authorization: Bearer $ANTHROPIC_API_KEY"
```